The Excel Output Spec is a reference file, `references/excel-output.md`, belonging to the tabular-review skill in the corporate-legal plugin (also called the Corporate Counsel plugin) of Anthropic's GitHub repository anthropics/claude-for-legal. It defines the Excel workbook that the skill produces: how to build it, which sheets it contains, what to avoid and how to defend against formula injection. The spec opens by calling the Excel file "the deliverable most deal teams will actually open."